Choosing which federation rule to look up, when listing the workspaces it is enabled in, is done by placing the rule's ID in the request URL. In the Claude API's List Federation Rule Workspaces endpoint, that ID is a string and fills the only variable segment of `/v1/organizations/federation_rules/{federation_rule_id}/workspaces`. The path parameter that carries it is named `federation_rule_id`.